**Beyond login and profile endpoints, what extras does Anthropic's example ask Claude Code to put into the user-management API?**

Under "Additional features," the sample REST API prompt in the guide "Scaling agentic coding across your organization" requests six things. Configuration should be environment-based, covering development, staging and production. Middleware should log requests and responses. A health check endpoint should exist at `GET /api/health`, and the API should support versioning with paths of the form `/api/v1/...`. User listing endpoints need pagination, meaning results are returned in pages. The last item is basic search functionality for admin user management.